Walking through every user profile in an organization on the Claude API can take several requests. Start with a call to the beta endpoint `GET /v1/user_profiles` that has no cursor, read the `next_page` string from the response, and send it back in the next call, repeating until it is null. The query parameter that receives this cursor is `page`.

```
GET /v1/user_profiles
GET /v1/user_profiles?page=page_MjAyNS0wNS0xNFQwMDowMDowMFo=
```